Since her developers started using an AI coding assistant, a quality manager has watched the queue of changes awaiting approval grow longer. She asks whether other companies hit the same wall.

Doctolib did. Anthropic's case study of the healthcare company reports that once Claude Code made writing code faster, the bottleneck moved to everything around it: reviewing each change with the care healthcare software demands, checking it for privacy and security risk, and confirming that it behaves once it ships. Cutting corners was never an option for Doctolib, because those checks protect 580,000 health professionals and their patients. Running every check on every change by hand was not realistic either. Nicolas Klarman, Staff Engineer at Doctolib, stated the aim: "Our goal is to implement comprehensive checks that humans cannot consistently perform due to time constraints."